**The server forgot the job**

A payroll-report service restarts and loses its in-memory job list. Carmen, its administrator, watches Claude Code ask about one job for several minutes, and then Claude says it can't tell how the job ended.

The service is a Model Context Protocol (MCP) server that runs reports as tasks. It now answers `tasks/get` status checks with JSON-RPC error `-32602`, which Claude Code reads as an unknown task ID. For a task in the background outside the cloud, Claude Code keeps asking for up to five minutes, then reports the outcome to Claude as unknown. In cloud sessions and claude.ai chats, about five minutes of retries also occur, followed by a report that the server no longer knows the task.

A second call may repeat the work, so Carmen should first ask Claude to find the outcome with the server's other tools.